Very long outputs from a batch job, such as a book-length draft, may need more room than the usual `max_tokens` cap gives. Claude's Message Batches API (asynchronous Messages API processing) can raise that cap to 300,000, provided the model is supported. Neither Claude Sonnet 5.6 nor Claude Opus 5.6 qualifies. Go developers create the batch with `client.Beta.Messages.Batches` and, in the `Betas` field of `BetaMessageBatchNewParams`, opt in to `output-300k-2026-03-24`:

```go
Betas: []anthropic.AnthropicBeta{"output-300k-2026-03-24"},
```